During a bye week, the editor of a fantasy-sports newsletter switches off the agent's recurring job, then notices a draft still growing. A session had started just before the switch. On Claude Managed Agents (beta), the recurring job is a deployment, and neither pausing nor archiving it stops sessions that are already running. Archiving the agent itself does not stop them either.

The two deployment actions differ in what happens next. Pausing stops new scheduled runs but still allows manual runs, which suits a one-week break in which the editor may want a special edition. Archiving the deployment ends the schedule permanently. To halt the draft in progress, the developer sends the `user.interrupt` event to that session. Once it is `idle`, it can be archived or deleted.